**Q: I saw a speed field when reading an agent in Terraform. My understanding is that fast mode costs more and only works on some models. Do I have that right?**

Yes, on both points. The `model.speed` field of the `anthropic_beta_agent` data source, part of the Anthropic Terraform provider, reports the inference speed mode of a Claude Managed Agents agent. It has two available values, "standard" and "fast", and it defaults to `standard`. According to Anthropic's provider documentation, `fast` gives significantly faster output token generation at premium pricing. Support for `fast` is not universal across models, and an invalid combination of model and speed is rejected at create time. In this data source the field is read-only.